Choosing which packages an environment on the Claude platform has, with or without stating versions, is done through one object of the beta Environments API, and that object is `BetaPackagesParams`. Describing the packages and versions an environment has available is the job of a second, similarly named object called `BetaPackages`.